`webhooks-2026-10-07` is the beta header for organization webhooks, which Anthropic added to the Claude Admin API on October 20, 2026. The `/v1/organizations/webhooks` endpoints register webhook endpoints for two event types. One is for when Anthropic restricts or bans one of the organization's user profiles, which identify the end customer behind an API request. The other is for when that restriction or ban ends. Access to the beta was requested by contacting the Anthropic account team.